**Some of our MCP resources should go straight into the Claude message and others should be uploaded. We're a polyglot team, so could someone list the functions for both cases?**

The Anthropic SDK's client-side MCP helpers offer a pair of functions per language. One converts a Model Context Protocol (MCP) resource to a Claude API content block, the other converts it to a file object for upload, and both take the resource as their argument.

| Language | Content block | File object |
| --- | --- | --- |
| TypeScript | `mcpResourceToContent` | `mcpResourceToFile` |
| C# | `BetaMcp.ResourceToContent` | `BetaMcp.ResourceToFile` |
| Go | `mcp.ResourceToBlock` | `mcp.ResourceToFile` |
| Java | `BetaMcp.mcpResourceContents` | `BetaMcp.mcpResourceFiles` |
| PHP | `BetaMcp::resourceToContent` | `BetaMcp::resourceToFile` |
| Ruby | `Anthropic::Mcp.resource_to_contents` | `Anthropic::Mcp.resource_to_files` |

Copying names across languages is risky: Go says `Block`, and the Java and Ruby names are plural. Python's pair is `mcp_resource_to_content` and `mcp_resource_to_file`.